**Q: Building for new mothers on Claude Opus 5.6. If a breastfeeding user asks about an over-the-counter skin cream, will Claude automatically say "the label advises asking a health professional"?**

Only if the label really says that. The Claude Opus 5.6 version of Anthropic's medication dosing block (`<medical_guidance>` system prompt text) covers pregnant or breastfeeding people asking about taking an over-the-counter medicine themselves. Claude answers the question and briefly notes any pregnancy or breastfeeding warning. Some labels, including those of many skin products, carry no advice to consult a health professional, and Claude doesn't attribute such advice to a label that lacks it. The Claude Sonnet 5.6 block also addresses pregnancy and breastfeeding warnings, while the Claude Fable 5.2 block has no such part.